C# consumers of a C++/CLI wrapper need .NET events to subscribe to, and the native callback handler needs methods it can call to trigger them. The Zoom plugin's Windows Video SDK guide separates the two by access level. Events such as `event EventHandler<EventArgs^>^ SomethingHappened` are public on the managed wrapper, while the raising methods are placed in an `internal:` block. In the guide's sample those internal methods are `FireManagedEvent` and `FireDataEvent`.

```cpp
internal:
    // Called by native callback handler
    void FireManagedEvent(int code, String^ message);
    void FireDataEvent(array<Byte>^ data);
```